**`InputRequiredResult` for missing information**

`InputRequiredResult` is the response a Model Context Protocol (MCP) server sends to ask the client for more input in the Multi Round-Trip Requests (MRTR) pattern of specification version 2026-07-28. It also handles incomplete retries. A client may fail to send everything listed in an earlier `InputRequests` object, the map of server-to-client requests. If the missing information is necessary to process the request, the server SHOULD reply with a new `InputRequiredResult` that requests it again, rather than returning an error.